**Making a field optional swapped one bug for another**

*Product listings sometimes give a warranty period and sometimes don't. With the field required, Claude filled in periods that weren't in the text. I made it optional, and now it's absent even for listings that state one. What's the right setup?*

Both symptoms are known with Claude structured outputs. When the input lacks a value and the schema doesn't allow `null`, Claude might make one up. When a property is optional, Claude might skip it even though the input has a value for it.

One pattern handles both: keep the warranty property required, and allow `null` for it. Use that combination for any property that your input might lack.